How close is a Claude Managed Agents session to its budget, and which thread accounts for the spending? A Developer or Admin can answer both in the Console session viewer by pressing `d`, which toggles a side panel with five tabs: Session, Events, Tools, Resources and Threads. The chart of cumulative cost against the budget appears with the details and metadata under Session. Cost per thread appears under Threads. The panel's name is the Inspector.